A runbook at a farm equipment diagnostics company says, "Open the Claude Console and add the alert URL." A new site reliability engineer follows it and wonders whether clicking through screens covers every kind of notification the team might want later.

It doesn't. The URL in question is an organization webhook endpoint, where Anthropic sends events about the organization, and the Claude Console manages these endpoints for only some event types. The Admin API under `/v1/organizations/webhooks` is where endpoints are created, listed, fetched, updated, and deleted.

The runbook should point to that path as the main route and describe the Console as an option for the event types it supports. Organization webhooks are in beta on the Claude API with the beta header `webhooks-2026-10-07`. An Admin API key can make all of the management requests.